**I've used cron dialects with seconds fields, `L` for last day, and @daily. I'm guessing none of that is valid in an Anthropic deployment's schedule expression. Correct?**

Correct. The `schedule.cron.expression` attribute of the Anthropic Terraform provider's `anthropic_beta_deployment` data source is a 5-field POSIX cron expression, and extended cron syntax is not supported. That rules out seconds fields and year fields, along with the special characters L, W, # and ?. Predefined shortcuts such as @daily are not supported either. What remains is the five fields for minute, hour, day-of-month, month and day-of-week, as in "0 9 * * 1-5" for weekdays at 9am.